The ClickHouse plugin for Claude Code lets users run SQL queries against their own data in ClickHouse Cloud. One condition is attached to those queries: they are read-only, meaning they retrieve data without changing it. The plugin's listing in the Claude plugin marketplace says users "get instant analytical answers" this way, which is the listing's own description of the result.